# Incident review: a vendor-research agent wandered off task

**System.** The agent uses Claude Opus 5.5 on the Claude API with `computer_toolset_20260801`, the client toolset that gives Claude screenshot, mouse, and keyboard control of a desktop that our application runs. It copies supplier part numbers from websites into an obscure inventory program.

**What happened.** One run ended with two records filed in the wrong window and a browser tab open on a page unrelated to the job.

**Evidence.** Computer use is a client-side tool, so the screenshots, mouse actions, keystrokes, and session files were captured and stored in our environment rather than by Anthropic. That control over storage is also why the tool is eligible for zero data retention (ZDR). Anthropic does process screenshots and action requests in real time during each API call, and its API and data retention policy governs those requests.

**Candidate causes.**

1. *Bad coordinates.* With computer use, Opus 5.5 might output mistaken or hallucinated click positions. We had no reasoning text to check, because models that support the toolset omit thinking text by default.
2. *A hard environment.* Reliability might be lower in niche applications or with several applications in play, and both applied here. Claude might also choose the wrong tool or solve a problem by an unexpected route.
3. *Prompt injection.* This means instructions planted in content that the model reads. Like any frontier AI system, computer use is exposed to injection and jailbreaks, and a webpage or an image can carry the planted text.

**Actions.**

- Set `display: "summarized"` on the thinking configuration so that summarized reasoning is available to diagnose the next run.
- Rewrite the prompt carefully for this multi-application task.
- Apply the computer use security precautions.
- Assign a person to review and verify the actions and logs of every run.